**`skills/rtms/references/environment-variables.md` (Zoom plugin for Claude)**

The file `skills/rtms/references/environment-variables.md` is a reference document in the RTMS skill of the partner-built Zoom plugin for Claude, found under `partner-built/zoom-plugin/` in the GitHub repository anthropics/knowledge-work-plugins. Titled "Zoom RTMS Environment Variables", it lists the standard `.env` keys for Zoom RTMS in a table that shows when each key is required, what it is used for, and where to find it in Zoom Marketplace. A separate list in the same file names the optional connection-tuning variables.